**Code review: a model picker built on the Claude Models API**

A pull request adds a helper, written with the Anthropic Python SDK, that finds Claude models with adaptive thinking and a large context window. The submitted version:

```python
[m for m in client.models.list().data
 if m.capabilities["thinking"]["types"]["adaptive"]["supported"]
 and m.max_input_tokens >= 200_000]
```

**Comment 1: remove `.data`.** To walk through all models, loop over the object returned by `client.models.list()` itself. That page object auto-paginates during iteration, and `.data` should not be used for this.

**Comment 2: replace the brackets with dots.** The model object is not a dictionary. Each field is a typed attribute, and that includes `capabilities`, so subscripting it raises `TypeError`. The path should read `m.capabilities.thinking.types.adaptive.supported`.

**Comment 3: guard `capabilities`.** This field holds a typed object or `None`. Check that it exists before descending to the `.supported` leaf. If the helper later reads finer entries, note that some of them, for example `context_management.compact_20260112`, can be `None` as well.

**Comment 4: give the size comparison a fallback.** Writing `(m.max_input_tokens or 0)` ensures the comparison has a number on its left side.

The revised version applies all four comments:

```python
[m for m in client.models.list()
 if m.capabilities and m.capabilities.thinking.types.adaptive.supported
 and (m.max_input_tokens or 0) >= 200_000]
```

It keeps each model whose context window is at least 200,000 tokens and which supports adaptive thinking, and it drops any model whose `capabilities` is `None`.